**Q: Claude Sonnet 5 gives me a brief reply to one question and a long write-up for the next, with the same system prompt. Is something broken?**

That variation is expected. Claude Sonnet 5 has no fixed default verbosity; it calibrates response length to how complex the task is. A simple lookup usually gets a shorter answer, and open-ended analysis usually gets a longer one.

If your product depends on a certain style or length of output, you might need to tune your prompts. To push responses toward brevity, for example, you could add an instruction like this:

```text
Provide concise, focused responses. Skip non-essential context, and keep examples minimal.
```